The trap table of the `is-this-a-problem` skill in Anthropic's product-legal plugin (anthropics/claude-for-legal) lists two product experiments that may be less simple than they sound. "Can we A/B test the pricing page?" can implicate consumer-protection and anti-discrimination regimes through differential pricing by segment; the catch is "Are both arms seeing the same price for the same thing? How are users assigned to arms?" "Can we auto-enroll users in the new feature?" can implicate consent and consumer-protection rules for users who previously opted out; the catch is "Does this respect existing preferences?"